**Reporting a compliance percentage for an unofficial MCP implementation**

Maintainers of a community SDK, or a team operating a custom Model Context Protocol (MCP) deployment, can measure their implementation and report a compliance percentage just as official SDK maintainers can. Official status is not a precondition. The tool for this is the MCP conformance suite, which SEP-2484 (created 2026-03-27) describes as available to every kind of implementation.